When code in a webpage calls the Claude API with no back end in between, the request is cross-origin (CORS), and the API won't accept it without one specific header, `anthropic-dangerous-direct-browser-access: true`. Developers using the Claude TypeScript SDK get that header sent for them through the `dangerouslyAllowBrowser` setting, given the value `true`. The header doesn't get past organization or workspace settings that block browser requests.